**Design note: rank on summaries, answer from full chunks**

*Context.* The Level 3 pipeline in the Claude Cookbook's Python guide to retrieval augmented generation (RAG), published July 2, 2024, pairs vector retrieval with LLM reranking, meaning that Claude reorders the search hits by relevance. It over-fetches first and narrows afterward. Each stored chunk carries metadata that includes a `summary`, a `chunk_heading` and the chunk's `text`.

*Two views of the same chunk.* The reranker and the answering step read different fields.

For ranking, `rerank_results` sends Claude the query plus summaries alone. Every candidate becomes one entry of the form `[i] Document Summary: {result['metadata']['summary']}`. The entries are joined by blank lines and enclosed in a single pair of `<documents>` tags.

For answering, `retrieve_advanced` leaves the summaries out and assembles the context from each selected chunk's heading and text, with one `<document>` wrapper per chunk:

```python
initial_results = db.search(query, k=initial_k)
reranked_results = rerank_results(query, initial_results, k=k)

new_context = ""
for result in reranked_results:
    chunk = result["metadata"]
    new_context += (
        f"\n <document> \n {chunk['chunk_heading']}\n\n{chunk['text']} \n </document> \n"
    )
return reranked_results, new_context
```

Here `db` is the guide's `SummaryIndexedVectorDB`, the vector database that holds the summarized chunks.

*Sizing.* Two parameters set the shape of the funnel. `initial_k`, default 20, is the number of candidates pulled from the database. `k`, default 3, is the number kept after reranking. `rerank_results` declares its own default of `k=5`, but `retrieve_advanced` passes its `k` explicitly, so the default pipeline keeps 3.

*Output.* Callers receive a tuple holding the reranked result list and the context string.